**Q: If I run the LSEG plugin's `/macro-rates` for Germany, it works with euros for the currency, right? I only pass a country code.**

Yes. While gathering input, the `/macro-rates` command in the LSEG Financial Analytics Plugin maps the chosen country to a currency, and DE maps to EUR. Four mappings are listed: US to USD, DE to EUR, GB to GBP and JP to JPY. The currency matters later in the workflow, because the real rate step calls the `inflation_curve` tool for the currency. CH appears among the example countries that the command accepts, but it is not one of the four listed country-to-currency pairs.